**Browser and computer toolset classes: constructor options**

The browser toolset class in the Claude Python and TypeScript SDKs (beta) takes the six options below, and each means the same in both languages.

| Python | TypeScript |
| --- | --- |
| `configs` | `configs` |
| `confirm` | `confirm` |
| `url_policy` | `urlPolicy` |
| `file_policy` | `filePolicy` |
| `tool_configs` | `toolConfigs` |
| The `_browser_state` method | `browserState` |

The last row sets the state report. The computer toolset class, also in beta, accepts a smaller set: `configs`, `confirm`, and `tool_configs` (`toolConfigs` in TypeScript).